Lukka Prediction Markets Data MCP, a Claude marketplace connector, names five typical uses in its listing. They are finding what markets exist on a given topic, comparing implied probabilities across venues, tracking how a market's pricing moved, measuring open interest and volume trends, and using market-implied odds as a signal alongside other research.